Meera administers the Claude Console organization at a freight-routing company. Some of her engineers come out of the Claude Code login with an API key and others come out with none, and she has been asking people in chat to pick the key-creating option. They keep forgetting.

Claude Console has a switch for this. On the organization's Security page, Meera turns off **Allow signing in to apps without an API key**. From then on, developers who sign in to Claude Code with Console have to use an API key. Changing the setting requires the Admin role in that Console organization.

She has some preparation to do first. Developers need both the **Allow creating new API keys** setting turned on and a role that can create API keys, or they can't keep signing in to her organization.